**I added the App Attest capability in Xcode for my iPhone app that calls Claude. Do I now write the attestation handshake myself, or where does the setup go?**

You configure it in Claude for Foundation Models, Anthropic's Swift package for Apple Foundation Models. App Attest, Apple's service for proving that an installation is a genuine, unmodified build, lets iOS and macOS apps call the Claude API at `api.anthropic.com` without shipping a key. Create an app integration in the Claude Console, copy its client ID (`clid_...`), and pass that to the package's `.appAttest(clientID:)`. The package handles the challenge, attestation and token renewal, so you write no handshake code. It is in beta, requires the OS 27 betas, and its APIs might change. Test on a physical device with a Secure Enclave.